The model `claude-opus-4-8` is Anthropic's recommended replacement for five retired models. Three are from the Opus line: `claude-opus-4-1-20250805` (Claude Opus 4.1, retired August 5, 2026), `claude-opus-4-20250514` (Claude Opus 4, retired June 15, 2026) and `claude-3-opus-20240229` (Claude Opus 3, retired January 5, 2026). The other two are `claude-2.0` and `claude-2.1`, both retired July 21, 2025. A retired model is no longer available, and requests to it fail. These dates hold for Anthropic-operated platforms such as the Claude API; Amazon Bedrock and Claude Models on Google Cloud (Google managed) set their own schedules.